**A template line copied from an old project**

Starting a board-game rules referee on `claude-opus-5-5`, a developer opens her usual prompt template. Its last line reads "Think step by step before giving your ruling." She plans to use thinking on the Claude API and asks a colleague whether the line should stay.

It should come out of the first draft. Thinking is the work Claude does before it answers, so it already does what the instruction asks for. The recommended start is a prompt without that sentence: just the game's rules and the disputed move. If the rulings turn out shallow, the next move is to raise effort, the setting for how many tokens Claude spends on the whole response, including how often and how deeply it thinks. Steering the thinking from the prompt comes after that.